A junior developer has been handed a ticket: add a check that tests a customer's setup before a video call. She has a list of function names but no idea what order they belong in.

The probe-sdk skill in the Zoom plugin, a partner-built Claude plugin, lays out the Zoom Probe SDK lifecycle in five steps:

1. Initialize, with `new Prober()` and optionally `new Reporter()`.
2. Permissions and devices, with `requestMediaDevicePermission` and `requestMediaDevices`.
3. Targeted diagnostics, with `diagnoseAudio` and `diagnoseVideo`.
4. Comprehensive diagnostics, with `startToDiagnose`, streaming live stats until the final report arrives.
5. Tear-down and cleanup, with `stopToDiagnose` or `stopToDiagnoseVideo`, `releaseMediaStream` and `cleanup`.

She can sort her list of names into these five groups and write the feature in that sequence, starting with initialization and finishing with the release of media streams and cleanup.